"Don't change anything yet, just tell me what you'd do." Amara, who maintains a research lab's data pipeline, types that line at the top of every Claude Code request before a large restructuring.

Claude Code has a permission mode that does this for her: Plan. Permission modes decide what Claude may run without asking, and in Plan, Claude researches and proposes changes without editing anything. Reads run freely. Commands that Claude runs to explore depend on one condition: when auto mode is available, auto mode's classifier (a separate model that reviews actions before they run) checks those commands and lets the approved ones run without a prompt. Amara reaches Plan by pressing shift-tab until the status bar at the bottom shows it, then reads the proposal before any file is touched.